# `domain_limit_exceeded` and the other 400 errors of Create Bundle Domain

`domain_limit_exceeded` is an HTTP 400 error code meaning that a Claude Tag Bundle holds as many Bundle Domains, its network rules, as it can. Only a create returns it. Like every specific error of the beta Claude API's Create Bundle Domain endpoint, it is found at `error.details.error_code` in the response body. The endpoint has five more codes with status 400:

- `bundle_attachment_not_supported`
- `bundle_on_call`
- `cmek_not_ruled_out`
- `cmek_operation_unsupported`
- `credential_host_restricted`